**Briefing: Claude Cowork becomes generally available (April 9, 2026)**

**What happened.** On April 9, 2026, Anthropic announced that Claude Cowork was generally available on all paid plans. Claude Cowork and Claude Code on Desktop both reached general availability that day on macOS and Windows, through the Claude desktop app at claude.com/download.

**What came with it.** The same announcement introduced organization controls meant to help teams deploy Claude Cowork company-wide:

- role-based access controls for Enterprise
- group spend limits
- expanded OpenTelemetry observability
- usage analytics that let admins see Claude Cowork adoption

**Who was using it.** Anthropic reported that the vast majority of Claude Cowork usage came from outside engineering teams. It drew a parallel with Claude Code, which had helped developers move from handing Claude questions to handing it whole tasks, and said it was seeing that same pattern across the entire organization with Claude Cowork.

**Why the controls were added.** By Anthropic's account, early enterprise adopters who watched Claude Cowork take hold in one team often wanted to extend it further. A wider rollout opened questions such as who gets access, how spend is managed, and how to see what is happening across teams. Anthropic's stated position was that putting agents with Claude Cowork's capabilities to work across an organization requires governance and visibility for admin teams.